# Actual Cost and Standard Cost in Bid/No-Bid Scoring

The `customer-inquiry-intake` skill in Anthropic's Claude for Manufacturing plugin scores its bid/no-bid recommendation on three inputs, weighted by the estimator's priorities where known. Two concern buildability: how far the job lies inside or outside the plant's demonstrated capability, and the number, severity and plausible workarounds of the constraint violations found earlier. The third is cost on comparable prior jobs, read from closed work orders in the ERP (NetSuite or Infor M3). The skill uses actual cost for this, by design.

| | Standard cost | Actual cost |
|---|---|---|
| Meaning | What the job was planned to cost | What the job did cost |
| Shows whether the last such job made money | No | Yes |
| Used as the scoring input | No | Yes, from closed work orders |

The skill's reference file, `bid-no-bid.md`, illustrates the gap with a part family that consistently runs 30% over standard. The plant loses money on that family each time it wins, and standard cost will never say so.

This ties to the file's view of why declining can be a good outcome. Quoting often takes hours of the department's most senior person, and spending them on a job the plant will lose or should not want is pure cost. A defensible no-bid frees that time for winnable RFQs (requests for quote).

Actual figures need context, so Claude is told to cite the specific work orders, give their dates, explain what made each comparable, and note their age. The file's reason is that "a comparable from two years ago was priced in a different material market", which the estimator should weigh accordingly.